**Isn't Claude Code's sandboxing just another name for the allow and deny rules in my settings?**

They are two separate layers. Sandboxing is isolation enforced at the operating system level, covering the filesystem and the network, and it applies to Claude Code's Bash tool. The allow and deny entries you're thinking of are permission rules, which decide whether a tool invocation is allowed, asked about, or denied according to the tool name and argument pattern. One layer judges invocations against your settings, and the other isolates the Bash tool's filesystem and network access through the OS. Writing permission rules is therefore not the same as sandboxing.